**Q: Coming from math plotting, I assumed (0, 0) is bottom left. And if Claude adds a border to my image, don't I subtract an offset?**

No on both counts. Bounding boxes, click points and UI element positions returned through the Claude API are measured from the top-left corner of the image, after any resize. Claude does pad every image up to a multiple of 28 pixels, but the extra pixels go only on the bottom and right edges. The top-left corner stays put, so there is no offset to subtract. If the image was larger than the model's limits, you still have to scale the coordinates back, using the resized dimensions and never the padded ones. Don't add the padding yourself.